The settings call in front of Amara asks for a key ID beginning with `ekey_`, and all she has is a long Cloud KMS path. She is configuring Enterprise Frontier Safeguards (EFS) on Google Cloud, a beta feature (Preview at Google), for a museum audio-guide writer that her company sells to galleries, and she opted to create her own encryption key.

The ID comes from registering the key with Anthropic. After giving the EFS key service access to the key, and while signed in with admin access (a Console Admin API key can't save keys), she runs this with the Python SDK:

```python
import anthropic

client = anthropic.Anthropic()

external_key = client.organization.external_keys.create(
    display_name="efs-google-cloud-us",
    provider_config={
        "type": "gcp",
        "key_name": "projects/KEY_PROJECT_ID/locations/LOCATION/keyRings/KEY_RING/cryptoKeys/KEY",
    },
)

print(external_key.id)
```

She saves the printed `ekey_` value, since the data controls call that stores her buckets and keys takes it.